At a travel company, Rashid's support agents talk to each other through the Model Context Protocol (MCP). Whenever the refund-analysis agent needs a long time, every agent behind it stalls and quick questions go unanswered.

SEP-1686, the MCP Tasks proposal created 2025-10-20, described the same pattern in an internal Amazon multi-agent system for customer question answering: slow agents caused cascading delays because their peers had to wait. The proposal supported this use case by enabling host applications to implement background polling for select tool calls without blocking agents.

For Rashid, the host application would attach a task, a durable state machine identified by a task ID, to the slow calls and poll in the background while agents continue other work. SEP-1686 records the experimental feature from the `2025-11-25` specification. The draft specification moves tasks into the `io.modelcontextprotocol/tasks` extension (SEP-2663), so he should check current requirements.